`tool_parameters` and `tool_input` are attributes that Claude Code adds to OpenTelemetry tool events when `OTEL_LOG_TOOL_DETAILS=1` is set. `tool_parameters` appears on both `tool_result` and `tool_decision` events and holds Bash commands, MCP (Model Context Protocol) server and tool names, and skill names. Its fields such as `full_command` are emitted untruncated. `tool_result` events additionally get `tool_input`, with file paths, URLs, search patterns and other arguments. There, any single value over 512 characters is truncated, and the total is bounded to about 4 K characters.